**Lab exercise: two skills, one repository, one session (Python SDK)**

In this exercise you give a Claude Managed Agents agent (beta, header `managed-agents-2026-04-01`) two skills through Git. A skill is a directory whose `SKILL.md` holds instructions for a workflow. Use a repository you trust, since mounted skills load without review, and a cloud sandbox.

**Step 1. Create these files, with paths relative to the repository root, and push them to the default branch.**

```
.claude/skills/code-review/SKILL.md
.claude/skills/release-process/SKILL.md
.claude/skills/release-process/scripts/run_checks.sh
```

Write each `SKILL.md` in the format used for uploaded custom skills, because repository skills share it. The second skill shows that a script can ship beside the instructions.

**Step 2. Mount the repository.** This is the ordinary GitHub mount request. Here `agent` and `environment` are objects you created earlier, and `client` is `anthropic.Anthropic()`.

```python
session = client.beta.sessions.create(
    agent=agent.id,
    environment_id=environment.id,
    resources=[
        {
            "type": "github_repository",
            "url": "https://github.com/org/repo",
            "mount_path": "/workspace/repo",
            "authorization_token": "ghp_your_github_token",
        },
    ],
)
```

If the repository is private, the personal access token in `authorization_token` must have access to it.

**Step 3. Predict each outcome, then check below.**

- (a) You delete the `mount_path` line.
- (b) You move the first skill to `.claude/skills/tools/code-review/SKILL.md`.
- (c) You move it to `skills/code-review/SKILL.md`.
- (d) You move it to `.claude/skills/SKILL.md`.

**Answers.** In (a) the field is optional and defaults to `/workspace/<repo-name>`, which for this URL is again `/workspace/repo`. In (b), (c), and (d) the skill isn't discovered at session start: the first path is nested too deep, the second sits outside `.claude`, and the third has no skill directory. Only `.claude/skills/<skill-name>/SKILL.md` at the root qualifies.